**Questions and answers: what Canva reported about Claude**

*What did Canva gain from Claude?*
Anthropic's customer story about Canva, the design and collaboration platform that deployed Claude for Work, lists four results. Prototyping is democratized, so employees can create designs without specialized tools. Code generation boosts engineering productivity. Team members can quickly write copy in the correct tone and nuance, which helps with polishing content and keeping the brand voice consistent. Business teams can create custom solutions independently.

*Was technical capability the only draw?*
No. The story also counts Claude's approachable interface and communication style as key differentiators. Samantha Garrett, who heads Canva's internal AI Solutions team, said that Claude "has this vibe in the way it responds" and that the way it communicates "leaves you feeling warm afterwards." Her remark concerns Claude as Canva's employees used it, and no model version is named.

*How was Canva planning to measure the value of AI?*
The company was moving from "AI everywhere" to "AI impact." The purpose of the shift was to better quantify the productivity gains and business benefits that its AI investments produced.

*How did Garrett compare AI with earlier technologies?*
She said, "Never before have we seen new technologies adopted so quickly and integrated so meaningfully as part of the day-to-day."

*What did she recommend?*
Because the AI space is changing so quickly, Garrett advised encouraging teams to experiment and learn as they go. "Rather than waiting for all the answers," she said, giving people space to test ideas and adapt helps the company grow with the technology.